**Decision guide: a cloud session or a local session in Claude Cowork**

Members of Team and Enterprise organizations have two places where a Claude Cowork session can run. The choice comes down to what the task needs and what the organization allows.

*Pick a session in the cloud when the work has to outlast the device.* A cloud session runs the task on Anthropic's infrastructure instead of the member's own machine. The work carries on across desktop, web, and mobile. A scheduled task still runs after the laptop is closed, with no device online at all.

*Pick a local session when the work should happen on the member's computer.* Claude's work then runs on that machine, and code runs inside an isolated virtual machine.

*Check whether the cloud option is open to you.* It depends on an organization-wide toggle named "Run Cowork in the cloud," found in Organization settings > Cowork, and its starting position differs by plan:

- On Team plans, the toggle is on by default. An owner may switch it off at any time.
- On Enterprise plans, it is off by default, and opening it takes two steps. An owner turns on "Run Cowork in the cloud" and then grants the Cowork in the cloud capability to a group with custom roles.

One configuration removes the choice. When the HIPAA configuration is applied to Claude Code (local mode) and Cowork (local mode), Cowork in the cloud isn't available, and no setting turns it on.